**"Production-shaped agent" sounds like marketing. What does that concretely mean in Anthropic's "Build a tool-using agent" tutorial?**

It refers to three capabilities that the tutorial's calendar agent gains on the Claude API after its first version, which makes just one hardcoded tool call:

1. **Multiple tools.** The agent offers both `create_calendar_event` and `list_calendar_events`, and the code dispatches on the tool name in each request.
2. **Parallel tool calls.** A response can hold more than one `tool_use` block (a request to run a tool), so the loop answers every one of them.
3. **Tool errors.** A failure, such as an event with more than 10 attendees, goes back to Claude flagged with `is_error: true` and doesn't crash the program.

The tutorial's last step then collapses all three into the SDK tool runner.